The Windsor.ai plugin for Claude adds data sources through the chat itself. According to its Claude marketplace listing, a user who wants to add a source, such as Google Ads or Shopify, asks Claude for the sign-in link. The number of sources depends on the plan: one is free forever, and more require a paid plan.